# Worked example: four reports from one request at a law firm

A law firm on Claude Enterprise has access to project tags and labels its claude.ai projects with a tag named **Client matter**, whose key is `client_matter`. Grouping by project or project tag in the Usage and Cost Analytics API is in beta. Billing first wants one November figure per matter, so the Python request groups by the tag alone:

```python
import anthropic

client = anthropic.Anthropic()

rows = client.beta.organization.analytics.cost.list(
    starting_at="2026-11-01T00:00:00Z",
    ending_at="2026-12-01T00:00:00Z",
    group_by=["tags.claude_project[client_matter]"],
    limit=1000,
)
```

Three rows come back, with amounts as decimal strings in cents:

| `client_matter` | `amount` |
| --- | --- |
| `M-101` | `"42000.000000"` |
| `M-207` | `"18000.000000"` |
| `null` | `"9500.000000"` |

**Verifying.** The analyst repeats the call with no group-by values and receives a single row for the whole range. The three amounts add to 69,500 cents, or $695.00, and the single row should show that figure, allowing for rounding in the last few decimal places.

**One total per project.** A partner asks which projects cost the most. Replacing the group-by list with `["claude_project_id"]` yields a row for each project.

**One matter, by day.** To study `M-101` alone, the analyst adds a project tag filter for that value. Setting `time_bucket_width` to `1d` then separates the rows by day. A project filter narrows a report to one project in the same way.

**Tokens.** Sending the same parameters to the usage endpoint returns token usage, and each row has `usage` where the cost report has `cost`.

Every one of these requests can span at most 31 days, and November's 30 fit. Shorter time buckets and other dimensions fall under separate limits.